# Help desk briefing: what users noticed with Claude Desktop v4.29.0

Claude Desktop v4.29.0 (2026-10-27) changed several managed settings in ways that users could see.

**A different opening view.** From November 10, 2026 (12:00 PM PT, by the device's clock), an unset `desktopHome` key opened Unified Claude at the app's next launch. Where Cowork was on, the unset key read as `standard`, a value under which `chatTabEnabled` and `chatAdvancedFileAnalysisEnabled` have no effect. One group kept its current view: deployments with Cowork on that set `chatSessionRetentionDays` and did not set `coworkSessionRetentionDays` to the same number of days. Earlier releases were unchanged. The exception did not last, since v4.16336.0 (2026-11-03) read an unset key as `standard` even where `chatSessionRetentionDays` is set.

**One more Microsoft 365 sign-in.** Users already connected through a `managedMcpServers` entry (a managed MCP server) with `server: "microsoft365"` signed in again once. The release began storing the saved sign-in per `tenantId`, `clientId`, `azureCloud` and `continuousAccessEvaluation`, so editing any of the four brings a fresh sign-in.

**GitHub prompts that policy cannot remove.** With `server: "github"`, `pull_request_review_write` began asking before every call regardless of the entry's `toolPolicy`, and was refused where Claude can show no prompt. Blocking it through `toolPolicy` stayed possible. The connector moved to github-mcp-server v2.0.2, whose new tools that make changes ask each time unless `toolPolicy` allows them by name or with `"*"`.

**A personal model picker setting that stops applying.** Entries in `inferenceModels` gained `behavesAs`, which names the Claude model behind an unidentifiable Model ID, such as a gateway alias, and gives the ID that model's effort levels and limits. As soon as one entry sets it, sessions started by Claude Desktop no longer read a person's own `modelPicker` setting from Claude Code's settings.